**Questions and answers: how Jeff Rubin of Syracuse University responds to doubts about AI**

Jeff Rubin is Senior Vice President and Chief Digital Officer at Syracuse University, where he led the campus-wide rollout of Claude. The answers below summarize his remarks in an Anthropic customer Q&A.

*Won't students have AI write their papers?*
Rubin said a bare prompt like "write me a paper on this aspect of World War II" amounts to "begging for people to use AI to answer it." His response is to show faculty how to change assessment.

*Should courses be built around stopping cheaters?*
He thinks not. Cheating is as old as education, he said, and teaching should be aimed at students who want to learn, whom AI helps learn more and faster.

*Where can worried faculty and staff go?*
Syracuse set up Communities of Practice, open forums for any faculty or staff member to discuss cheating, mental health, sustainability or other AI concerns. The psychologists, education researchers and technologists involved are charged with helping create guidance and informing the community.

*Does saved time mean less work?*
In one case he cited, it did not. A budget planning officer cut tasks from hours to minutes with Claude and, asked if he left early, said he got more done.

*Why is Rubin optimistic?*
Growing up in the late '70s and '80s, he had only an encyclopedia; Google, Wikipedia and AI followed. He has banned "I don't know" at home, because this generation can reach far more than any before it.